`get_navigation` and `get_api_endpoint` round out the tool set of the Claude Platform docs MCP server, the recommended route for an agent to read current Claude Platform documentation. They sit beside `search_docs` and `get_doc`, which brings the server's total to four tools. When `search_docs` and `get_doc` are available in a session, an agent should use them, provided that they come from a server whose name contains `claude-platform`.